Holiday season is the wrong time for surprises at a toy retailer, so the developer of its gift-suggestion chatbot checks whether Claude Opus 4.6 could disappear during the December 2026 rush.

The model's lifecycle status answers this. Claude Opus 4.6 was released on February 5, 2026, and its status is Active (legacy), meaning it is still available although it is no longer the current Opus model. Retirement will come not sooner than February 5, 2027, which falls after the December rush. That date is an earliest bound, not a scheduled shutdown day.

The developer can keep `claude-opus-4-6` in place through the holidays and should also consider migrating to Claude Opus 5.6, the current Opus model. Anthropic provides a migration guide covering what changes from Claude Opus 4.6 to Claude Opus 5.6.